**Separating a bad ID from a disabled settings endpoint**

Reading the error text will not show why a request for an organization's settings failed, because the Claude Compliance API intentionally gives one 404 body for an invalid UUID, an organization beyond the key's coverage, and an endpoint not enabled for the parent organization. Elimination does the job: find the ID in List organizations and retry with it. If that known-good ID fails too, the endpoint is not enabled, and your Anthropic representative is the person to contact. The endpoint that conceals existence this way is `GET /v1/compliance/organizations/{organization_id}/settings`.